An estimator is told that a job is beyond the shop, with no hint of which requirement caused the trouble, so she has to reread the whole drawing to find it.

The `customer-inquiry-intake` skill in Anthropic's Claude for Manufacturing plugin tells Claude to report each violated constraint specifically, never as a general fail such as "Does not meet plant capability". Its model report reads:

> "True position of 0.0005 in on the 4x mounting holes is below this plant's demonstrated capability on 3-axis milling, which is 0.002 in. Everything else on this line — 6061-T6, the envelope, clear anodize — is within profile."

She can act on that. She may know that a different machine holds the tolerance, that the customer will accept a deviation, or that this is the reason to decline. The general fail tells her none of these things.